**Showing different Claude Code plugins to different users**

Suppose two teams should each see their own list of plugins. One marketplace can't split its list that way, because Claude Code displays the whole catalog to any user who adds it, and nothing on an entry names an intended audience. The workaround is one marketplace per audience, each with its own `marketplace.json`. With two GitHub repositories, each team runs only its own command in a Claude Code session:

```
/plugin marketplace add your-org/team-a-marketplace
/plugin marketplace add your-org/team-b-marketplace
```